**What will I have to write myself to use message threads with the Anthropic Rust SDK?**

The work that a helper does in other languages, because the Rust SDK offers the `thread` request parameter but no thread helper. For this Messages API beta, your code should:

1. Send the header `message-threads-2026-08-12` on every request.
2. Start with the full request plus `"thread": {"type": "create"}`.
3. Follow with only new messages and `"thread": {"type": "continue", "previous_message_id": "<previous response id>"}`, using the latest response `id` and omitting `system` and `tools`.
4. Keep every message locally, and on a 404 whose `error.details.error_code` is `thread_not_found`, resend the full conversation, with `system` and `tools`, in a new create request.